**Projects in Claude**

Projects in Claude are self-contained workspaces. Each project has its own chat history and its own knowledge base. Inside a project, a user can upload documents, provide context, and hold focused chats with Claude. Every Claude user can create projects, including people on free accounts. The free plan has a cap: a free user can create a maximum of five projects.